**Q: Do I always have to include an M&A deals analysis when writing a report with the initiating-coverage skill's template? I assumed it was mandatory.**

No. The report template in Anthropic's anthropics/financial-services repository heads that part "Precedent Transactions [If Applicable]", so it is conditional.

When it applies, the template asks for a table of past deals with these columns: date (MM/YYYY), target, acquirer, deal value in $B, EV/Revenue, EV/EBITDA and premium, where EV means enterprise value. A Median row at the bottom covers the two multiples and the premium, while the deal value column has no median entry. A "Control Premium Analysis" follows the table and discusses the typical premiums in the industry.